`system.message` events give a developer a way to extend an agent's system-level context in Claude Managed Agents (beta). The event is sent between turns of an existing session, and its content is appended. It does not rewrite the configured `system` field, the system prompt, which stays fixed for the session's lifetime. A session that needs a different `system` value from its agent's must get it at create time through `agent_with_overrides`.